**Q: I came across something called "Wordpress MCP" in the Claude marketplace. What does it actually do?**

Wordpress MCP is a plugin listed in the Claude marketplace for managing WordPress sites. It works through the WordPress MCP Adapter, which the listing names as the route by which the plugin manages a site. The listing's one-line description reads: "Manage WordPress sites through the WordPress MCP Adapter — content, admin, WooCommerce, and more." In practice that description covers three named areas: content such as posts and pages, site administration such as users and settings, and WooCommerce store management such as orders and products. The listing page carries an "Add to Claude" link.